Receiving a `code` on a Zoom OAuth callback is not enough to continue. If that callback arrives without a state value, or with an invalid one, the advice is to reject it and begin authorization again. The value should be generated and checked in every user OAuth flow, kept short-lived and used a single time. The Zoom plugin's OAuth runbook, in the partner-built plugin for Claude, sets out these rules as its `state` Parameter Guardrail.